**How long "Block auto-updates" lasts on a device**

The **Block auto-updates** switch in the Enterprise Admin Console, from Claude Desktop 7.37095.0, is kept on the device if it was turned on at the last configuration download. Updates then stay blocked at each launch. The block holds until the app, at a launch, downloads a configuration in which the switch is turned off, and it ends at that launch or at the next one. Signing out also ends it.